**Why the advisor tool's first call counts most**

The advisor tool (`advisor_20260301`, beta in the Claude Messages API) delivers most of its value on the first call, while the executor model's approach has not yet crystallized. Anthropic's suggested timing block scales calls to the task accordingly. Tasks longer than a few steps get at least one call to the advisor model before an approach is chosen and one before the work is declared done. Short reactive tasks, where just-read tool output dictates the next action, need no repeated calls.